After launch, a cleanup pass at a courier co-op removed an outbound firewall rule labeled "install only". Claude's link to the dispatch tools kept working until the team tried to rotate its token.

The link is an MCP tunnel on Claude Platform, a research preview on the Claude API that connects a workspace to private Model Context Protocol (MCP) servers. Its setup component reaches `api.anthropic.com` on port 443 over TCP in two situations: provisioning and token rotation. The deleted rule therefore has to be restored, because rotation depends on it long after installation.

While editing rules, the developer checks the internal side as well. The proxy, Anthropic's routing component in the tunnel stack, must reach each upstream MCP server at runtime. No fixed port applies to that hop; it uses the ports and protocols that the co-op configured for its servers.